Token rates for Claude Fable 5.2 and Claude Opus 5 depend on whether a request runs at standard speed or in fast mode. All figures are USD per million tokens:

- Claude Fable 5.2, standard: $8 input, $40 output
- Claude Fable 5.2, fast mode: $16 input, $80 output
- Claude Opus 5, standard: $5 input, $25 output
- Claude Opus 5, fast mode: $10 input, $50 output

On each model, the fast mode rate is twice the standard rate.